**Which MCP limits reach agents passed with `--agents`**

An MCP server supplied inline through Claude Code's `--agents` flag, or through the SDK `agents` option, is something the caller asked for explicitly. For that reason it passes unfiltered by `--strict-mcp-config`. It still has to satisfy restrictions from managed settings, which bind all subagents regardless of the way they were defined. If such a server must be blocked, managed settings can do it and `--strict-mcp-config` can't.